A new account executive is joining Dmitri's team at a solar installer on Monday. Dmitri has to add her to the team, the sales pipeline and the shared drive, then put another product on an open deal. He would like to know whether Claude has actions for these chores in his company's workspace.

Ambiguous, a workspace for human-AI collaboration available as a Claude marketplace plugin, lists tools whose names fit this list. For its CRM (customer relationship management) app there are `add_deal_line_item` and `add_pipeline_member`. Membership tools include `add_team_member` and `add_shared_drive_member`. For mail, the plugin lists `add_forwarding_address` and `add_mail_thread_comment_reaction`, and for activity it lists `ack_mentions_activity` and `ack_thread_activity`. Dmitri's onboarding steps line up with the three member tools, and the extra product lines up with `add_deal_line_item`.